Claude 3D Builds, Anthropic's beta feature for designing 3D models with Claude, exports three file formats. STL and 3MF files are the options for 3D printing. A STEP file is the option for taking the design into other CAD software. These exports are part of the feature's "Build it" step, which also supplies parts and step-by-step instructions.